For reproducible builds, a ticket-triage service pins every dependency to a date. Its engineer pins each Anthropic tool by the digits in its type string, then reaches the entry connecting Claude to an MCP server and finds no digits to pin.

That entry is the MCP connector, a server tool that runs on Anthropic's infrastructure. Most Anthropic-provided tools carry a `_YYYYMMDD` suffix, but its type is simply `mcp_toolset`. Versioning is carried in the `anthropic-beta` header, so the header is what the engineer pins. There are three values: `mcp-client-2026-11-21`, `mcp-client-2026-09-15` and `mcp-client-2025-11-20`.

The request sends one that its platform accepts, which may not be the newest. Where the platform accepts the 2026-09-15 value, for example:

```
anthropic-beta: mcp-client-2026-09-15
```